A chess-coaching site posts "Your analysis has begun!" to the player when the agent gets going. Players who ask a follow-up question receive the same greeting again.

The site listens to `session.status_run_started`, a Claude Managed Agents webhook (beta). It triggers at every transition of the session's status to `running`, not just the first, so a session that resumes after waiting sends it again. To greet once, record the session ID the first time and skip later deliveries for it. On the session's event stream the matching event is named `session.status_running`, so code shared between the two channels has to recognize both names.

A related webhook, `session.status_rescheduled`, means a transient error occurred and the session is retrying automatically. The site can show "retrying" for that one without restarting anything.